**Loading a plugin's config or template into a command**

When a Claude Code plugin command needs settings or an output template stored inside the plugin, it references the file with `@` followed by a path that begins at `${CLAUDE_PLUGIN_ROOT}`, the plugin root variable.

```markdown
@${CLAUDE_PLUGIN_ROOT}/templates/template-name.md
@${CLAUDE_PLUGIN_ROOT}/config/config-name.json
```

Generation work uses the Markdown template on the top line, while the JSON path below it loads configuration. The command-development skill in Anthropic's plugin-dev plugin names these the plugin template usage pattern and the plugin configuration loading pattern.